# Which Claude Desktop version does a migration to Claude Enterprise need?

When an organization moves Claude Desktop from a cloud provider to Claude Enterprise, each user's work migrates on the version installed the first time they open Claude Enterprise after the configuration change. Pick the version before that change, using the highest row that applies.

| Situation | Minimum Claude Desktop version |
|---|---|
| Any computer | 4.16336.0 |
| The user moved to this new computer with a Claude Desktop export | 5.11492.0 |
| Anthropic turned on the migration of memory for the organization | 6.6395.0, on every computer |
| You want Claude to skip copying memory through one of the two settings below | 20.24353.0 |

**Export row.** Releases before 5.11492.0 leave three parts of the export behind: its scheduled tasks, its projects without sessions, and the project instructions the user accepted.

**Memory row.** Before 6.6395.0, a migrated project can reach the user's Claude account ahead of the memory copy, in which case its memory isn't copied.

**Skip row.** One setting is an `mcp__memory` entry in `disabledBuiltinTools`, kept in the policy or profile, and copied there if a bootstrap server sends it. The other is `autoMemoryEnabled` set to `false` in a computer's Claude Code managed settings. If you have the `mcp__memory` entry and want memory migrated, remove it and have users restart the cloud provider app, called Claude (third-party), before the configuration change.

**Computers that already migrated on an old release.** Updating recovers only part of what was missed. A computer that migrated before 4.16336.0 writes the migration's status file once updated, provided `importThirdPartyHistoryIntoOrgUUID` is still deployed. One that migrated before 3.1623.0 gains plugin marketplaces too, but the sessions and projects it already migrated don't get folders added.